**Detecting when a Zoom meeting starts or ends**

An app built on the Zoom Apps SDK can learn that a meeting has started or ended by reading the `action` value on a lifecycle event. A start arrives as `'started'` and an end as `'ended'`, and these two are examples rather than the complete set. The event that delivers them is `onMeeting`, which has to be among the `capabilities` given to a successful `zoomSdk.config()` call before the handler is registered.

```javascript
zoomSdk.addEventListener('onMeeting', (event) => {
  console.log('Meeting event:', event);
});
```